**Three edits that can turn into a 400**

Revising the system prompt, altering tool definitions, or touching an older message can each invalidate the thinking Claude produced afterward, and the Claude API can answer with a 400 error. Applications avoid it by adding every update to the end of the conversation, keeping it there, and never rewriting what was sent. The behavior belongs to preserved thinking on Claude Haiku 5.5, Sonnet 5.5 and 5.6, Opus 5.5 and 5.6, Mythos 5.1 and 5.2, and Fable 5.1 and 5.2, and the test that fails is the prefix check.